**Q: I launch Claude Code with `--worktree` and pass a relative path to `--add-dir`. Which folder does the Bash sandbox actually get?**

Since Claude Code 2.1.327, the answer depends on where the relative path points.

If the `--add-dir` path is beside the launch folder, the Bash sandbox gets that folder, not one beside the worktree.

If the path is above the launch folder, some starts behave more narrowly. Take this example:

```bash
claude --worktree --add-dir ..
```

For some `--worktree` starts with a relative path like `..`, version 2.1.327 gives the Bash sandbox only the worktree. The same limit applies to a `--bg` session. Anthropic's changelog says this covers some such starts and doesn't spell out which ones.